**Pull request: temporary `drop_block` fallback for the Claude Opus 5.6 worker**

*Why.* Our summarizer rewrites old turns, and Claude Opus 5.6 then rejects the thinking blocks we replay with a 400 saying the block "is bound to a different conversation". The Claude API allows two quick recoveries: remove the affected thinking blocks and retry once, or resend with `thinking.block_binding.prefix_mismatch_behavior` set to `"drop_block"`. This change takes the second route.

*What changed (Python, raw request).*

```python
headers["anthropic-beta"] = "thinking-binding-controls-2026-08-01"
body["thinking"]["block_binding"] = {"prefix_mismatch_behavior": "drop_block"}
```

The two lines must ship together. The field is in beta, and sending it without `thinking-binding-controls-2026-08-01` yields a different 400 that ends `block_binding: Extra inputs are not permitted`. The beta is available on the Claude API, Claude Platform on AWS, Bedrock and Vertex. Foundry is unconfirmed, so the Foundry deployment keeps the stripping route.

*Not covered.*

- **Tampered signatures.** ``Invalid `signature` in `thinking` block`` without the "different conversation" sentence means the signature itself was altered, not the history around it. It always returns 400, and `"drop_block"` has no effect on it.
- **Message Batches API jobs.** They leave the setting unset. There, an item that fails the check does not fail: the offending thinking blocks are dropped, or on some models can go through. Only `prefix_mismatch_behavior: "error"` would mark such an item `errored`, so a clean batch run proves nothing about the summarizer.

*Follow-up.* This fallback is a stopgap. A second pull request makes the summarizer stop altering messages that precede existing thinking blocks.